**Q: I've maintained ML classifiers for years, so I assume every moderation policy change means relabeling a pile of data. Is it the same if we move to Claude?**

That assumption holds for traditional ML but not for Claude. Once a traditional ML approach to content moderation is established, altering it is laborious and data-intensive work. Claude can easily adapt when you change a moderation policy or add a new one, and it does so without extensive relabeling of training data. This matters when your product or your customers' needs keep shifting. If you expect your rules for user-generated content to evolve over time, treat that as a key reason to prefer an LLM such as Claude over a traditional ML or rules-based moderation system.